**Pre-launch checklist for a new scheduled deployment**

Run through these items before putting a recurring agent on Claude Managed Agents (beta, header `managed-agents-2026-04-01`, set automatically by the SDK). Each cron firing of the deployment creates a session. The example uses Python.

```python
deployment = client.beta.deployments.create(
    name="Hourly queue monitor",
    agent=agent.id,
    environment_id=environment.id,
    async_tools={"type": "enabled"},
    initial_events=[
        {"type": "user.message",
         "content": [{"type": "text", "text": "Check the support queue."}]},
    ],
    schedule={"type": "cron", "expression": "0 * * * *", "timezone": "America/Los_Angeles"},
    budget={"type": "limit", "max_list_cost": {"amount": "200", "currency": "USD"}},
)
```

1. **Quota.** An organization may hold at most 1000 scheduled deployments. Contact Anthropic support if the plan needs more.
2. **Schedule syntax.** `expression` follows standard POSIX cron field order (`minute hour day-of-month month day-of-week`), and `timezone` takes an IANA identifier. Read `schedule.upcoming_runs_at` in the response to confirm the parse.
3. **Downstream timing.** Those listed times are exact, but real execution is spread out to distribute load. Jitter reaches up to 15% of the gap between runs, floored at 5 seconds and capped at 9 minutes. This hourly monitor can start 9 minutes late, so a job that expects its output at five past the hour is unsafe.
4. **Budget units.** The `budget` object is the one that sessions use. `"200"` is a string of cents, here $2, and only `USD` is accepted. Each fired session receives a copy of the cap and then acts like any budgeted session.
5. **Approvals.** No client is present at fire time. Calls that pause for approval (`auto` with no determination, or the MCP default `always_ask`) need a `session.status_idled` webhook handler, otherwise the run waits indefinitely.
6. **Async tools.** This deployment enables them, so that webhook might not fire for such a call. List the events of `running` sessions too.